**Several review passes without several reviewer definitions**

Getting multiple independent reviews of a code change does not require creating multiple reviewer agents. In a Claude Managed Agents (beta) multiagent session, threads are context-isolated and run in parallel in the same container, so reviewers given an identical brief each work in a separate context. The lead rosters one read-only reviewer by ID and spawns it as often as it wants passes, since one rostered agent can be spawned many times. Q&A, tutoring and support agents that handle one question at a time should not add such checkers.